The Claude for Government host carries two kinds of traffic for Claude Desktop: the app's configuration and model inference. Every device on which the app is deployed must be allowed to reach it. The connection uses HTTPS on port 443, and the host is allowlisted by hostname because Claude for Government does not publish IP addresses for it.